Section 4 of the k12-teacher-skills Individual Contributor License Agreement v2.2, headed "Legal Entitlement", has the Contributor represent that they are legally entitled to grant the agreement's license. It also addresses employers who have rights to intellectual property the Contributor creates that includes the Contributions. In that case the Contributor represents one of three things: that they received permission to contribute on the employer's behalf, that the employer waived such rights for the Contributions, or that the employer executed a separate Corporate CLA with Anthropic.